`CLAUDE_RUNNER_SPAWN_REASON` tells a Claude Code `spawn-runner` hook why the orchestrator of a self-hosted environment is asking it to start a runner. Three rules apply when reading it. Expand it as `"${CLAUDE_RUNNER_SPAWN_REASON:-}"`, since it can be unset. Start the runner regardless of the value. Keep a default branch in any logic that switches on it, because Anthropic can add values. The variable requires Claude Code v2.1.318 or later on the orchestrator, and self-hosted environments are in public beta on Team and Enterprise plans.

```bash
case "${CLAUDE_RUNNER_SPAWN_REASON:-}" in
  runner_lost) echo "previous runner was lost" >&2 ;;
  *) echo "other or unset reason" >&2 ;;
esac
# start the runner here for every value
```